Adopting a powerful new tool feels a lot less overwhelming when a few dedicated people track its updates, pass along only what colleagues need, and field questions first. Those people are what Betty Woods calls champions. Woods, Miro's Scaled Success Lead for Global Programs, ranked nominating them as her top recommendation when Anthropic asked where a team new to Claude Cowork should begin.